Before moving a trace-exporting deployment of self-hosted Claude Managed Agents from 0.18.0 to 0.20.0, list every model gateway and MCP server that turns away headers it doesn't know. Each of them needs one more header allowed. On 0.20.0, a server that exports traces passes on two of the caller's headers: `traceparent` and, as the change from 0.18.0, `tracestate`. Permit `tracestate` on each strict service that you found.